On technical debt, Anthropic's guide "The Founder's Playbook: Building an AI-Native Startup" says that accumulating some of it at the MVP (minimum viable product) stage is a reasonable tradeoff for velocity. At Launch, the debt becomes more expensive to fix the longer it goes unaddressed. The guide's remedy has three parts: a systematic architectural audit to identify structural weaknesses, targeted refactoring to address the worst of them, and a meaningful expansion of test coverage so that new feature work doesn't reintroduce the same problems.